No helper object is needed to stop re-uploading a conversation to the Claude API. From cURL, the CLI or a plain SDK call, the first request sends `system`, the full `messages` and `thread={"type": "create"}`. In Python, with that response saved as `first`, the follow-up keeps the same `model` and `betas` and carries only the new message:

```python
second = client.beta.messages.create(
    model="claude-opus-5-6",
    max_tokens=1024,
    messages=[{"role": "user", "content": "Now summarize that."}],
    thread={"type": "continue", "previous_message_id": first.id},
    betas=["message-threads-2026-08-12"],
)
```

This is a message thread (beta), driven by hand through the `thread` field.